Long-deprecated parts of the Claude API's Python SDK remained available through the 0.x releases, so an older project may still depend on them. Those parts are gone as of `anthropic` 1.x. A project that upgrades from 0.x needs to find its uses of the removed surface and change them, although the SDK's methods were not restructured.